"Which workspaces does this service account have?" Priya inherited her startup's Anthropic organization from an engineer who changed teams, and his handover notes name a service account without answering that question.

The Claude API answers it with List Workspaces For Service Account, an endpoint in the beta API reference. It is a `GET` request, and the service account's ID goes in the path:

```
GET /v1/organizations/service_accounts/{service_account_id}/workspaces
```

Priya has to authenticate with an OAuth access token that carries the `org:admin` scope. An Admin API key is not accepted, even though this call only lists workspaces. The requirement matches the one on the endpoints that add and remove them. To obtain the token herself, she runs:

```
ant auth login --scope org:admin
```

A workload identity federation rule is the other source of such a token.